**Q: Checking my understanding of the Zoom Video SDK for Windows: to list participants I go through the session object first, not straight from the SDK root. Is that right?**

That's right. The Zoom plugin's "SDK Architecture Pattern" guide, part of anthropics/knowledge-work-plugins, places the session at Level 2 of the SDK's singleton tree and the users at Level 3. Calling `sdk->getSessionInfo()` gives you the `IZoomVideoSDKSession`. From it, `getMyself()` returns the local `IZoomVideoSDKUser`, and `getRemoteUsers()` returns the other participants as an `IVideoSDKVector<IZoomVideoSDKUser*>*`.

```cpp
// Level 2: Session
IZoomVideoSDKSession* session = sdk->getSessionInfo();

// Level 3: Users
IZoomVideoSDKUser* myself = session->getMyself();
IVideoSDKVector<IZoomVideoSDKUser*>* remoteUsers = session->getRemoteUsers();
```

The `sdk` pointer here is the root singleton returned by `CreateZoomVideoSDKObj()`.